**Q: Who's behind Outtake, and who uses it?**

Outtake is an AI cybersecurity platform founded in 2023. Its founder and CEO is Alex Dhillon, who was formerly on Palantir's moonshot team. According to Anthropic's July 22, 2026 article on the company, Outtake uses fleets of AI agents to autonomously detect, investigate, and dismantle threats aimed at its customers. Those threats range from cloned login pages to entire adversarial networks. The article describes the customers by category: they include leading AI labs, major hedge funds, and US federal agencies. One of Outtake's agents, a cyber investigator called the Recon Agent, was built on Claude.